**My understanding is that the Zoom Events API handles attendee actions both for a whole event and for a single session. Can you confirm?**

That is correct. The Events reference in the partner-built Zoom plugin, held in Anthropic's knowledge-work-plugins repository, shows four Attendee Actions operations, two at each level. At both levels GET lists the actions and PATCH updates them.

```
GET   /zoom_events/events/{eventId}/attendee_action
PATCH /zoom_events/events/{eventId}/attendee_action
GET   /zoom_events/events/{eventId}/sessions/{sessionId}/attendee_action
PATCH /zoom_events/events/{eventId}/sessions/{sessionId}/attendee_action
```

The event-level operation IDs are `ListEventAttendeeActions` for GET and `UpdateEventAttendeeActions` for PATCH. For a session, the path adds `sessions/{sessionId}`, and the operation IDs are `ListSessionAttendeeActions` for GET and `UpdateSessionAttendeeActions` for PATCH.